# How a request travels through the Claude apps gateway

The Claude apps gateway is a self-hosted service, included in the `claude` binary, that sits between developers' Claude Code clients and a model provider. The provider behind the gateway is called an upstream. Inference can be forwarded to six upstreams: Amazon Bedrock, Claude Platform on AWS, Claude Models on Google Cloud (Anthropic managed), Google Cloud's Agent Platform, Microsoft Foundry, and the Anthropic API. Model translation happens per upstream, and failover is supported. Three upstream types carry a gateway version requirement that an operator checks before adding them: Amazon Bedrock Mantle, Claude Platform on AWS, and Claude Models on Google Cloud (Anthropic managed).

Whatever `anthropic-beta` values the Claude Code CLI sends, the gateway delivers to every upstream, which spares operators from maintaining a beta allowlist. The CLI still decides what it sends. On gateway sessions it doesn't enable first-party-only optimizations such as global cache scope and token-efficient tools, so those are not available.

Standard prompt caching does work. The gateway passes `cache_control` breakpoints along to each upstream, and the CLI uses the 5-minute cache TTL (time to live) by default. The 1-hour TTL is an opt-in set in a gateway policy. It is appropriate only when the upstreams offer that TTL for every model the gateway serves, because a request fails if an upstream rejects the TTL.

The 1M token context window is also available. Fable models, Sonnet 5 and later, Haiku 5.5, and Opus 4.7 and later run with the 1M window by default. For the Fable and Opus models, that default depends on the developer machine running Claude Code v2.1.287 or later.